Network hardening for a Claude Platform MCP tunnel (research preview) consists of two restrictions. The first is `upstream.allowed_ips`, the proxy's primary defense against server-side request forgery (SSRF), which should hold the smallest CIDR ranges that cover the MCP servers. The second limits network reach: the proxy and cloudflared should be able to contact only the destinations listed in the tunnel network requirements. Kubernetes deployments enforce that limit with NetworkPolicy, and Docker Compose deployments enforce it with host firewall rules.